**What makes a Claude API feature a candidate for ZDR, and what happens with the ones that aren't?**

The deciding question is whether the feature has to store customer prompts or responses in order to work. If it has no such need, it might qualify for zero data retention (ZDR). Note the "might": needing no storage makes eligibility possible without guaranteeing it, so confirm in Anthropic's feature eligibility table.

Some features can't function without storage. For those, Anthropic aims at the smallest retention footprint possible and holds only what is technically necessary to make the feature operate. Each feature's page documents what it holds.